A property-management company runs a nightly job that rewrites bucket policies and IAM roles across its AWS accounts to a standard form. A developer is about to include the bucket that serves its Claude tenant-support assistant.

She should exclude those resources from the job. With Enterprise Frontier Safeguards customer-owned storage on Amazon S3, the beta feature that keeps Sealed Safety Data in your own bucket, four things must stay as created once the bucket and roles exist:

- the bucket
- its bucket policy
- the policy of its KMS key
- the IAM roles that give Anthropic access

Setting `ReviewExpiryDays` is the single change you are allowed to make. Anthropic's checks fail if they find any other change, so a standardizing rewrite that they detect would cause a failure even when it was well meant.